Whenever Stefan has a question about an edit, he selects the changed lines with his mouse, copies them, and pastes them into his next message to Claude Code.

The diff panel can attach them for him. It opens with `/diff` and needs fullscreen rendering, a git repository, a terminal at least 110 columns wide, and Claude Code v2.1.287 or later. In the `Current` view, which shows the working tree, an `ask` button sits at the right of each file's name above its diff. Stefan clicks it for `invoice.py`, and his next prompt includes that file's diff. The button reads `asked ✓` until he sends that prompt.

Only one file is attached this way at a time. If he clicks `ask` on `tax.py` before sending, that file's diff replaces the one for `invoice.py`.